**If I split an Inspector load test over several processes, do I have to stitch the results together myself? The p99 in the progress output also looked worse than the final number, which confused me.**

You get one combined result. With `--load-workers`, the MCP Inspector CLI collects each worker's counts, error tallies and latency histograms and merges them exactly, as though a single recorder had watched every call. The summary includes `"workers": n`, and any thresholds or baselines are evaluated against the merged figures.

The mismatch you saw is expected. Progress lines sum the workers' latest reports but display the p50 and p99 of the slowest worker; only the final summary has exact latencies.

Pacing and placeholders also hold across processes: each worker's rate grid is offset so calls interleave evenly, and `{{seq}}` and `{{worker}}` values never repeat between workers.